# Questions and answers: conversation history in a Claude API agentic loop

**What is the agentic loop?**
It is a `while` loop around `client.messages.create` in the Anthropic Python SDK. As long as the response's `stop_reason` equals `"tool_use"`, the code runs what Claude asked for, sends the outcome back and requests the next step. Any other `stop_reason` ends the loop.

**Why not make one request and one follow-up?**
That design assumes exactly one tool call. Real tasks often take more. A calendar agent may create an event, read the confirmation, and then create a second event.

**How many iterations should the code plan for?**
It plans for no particular number. The loop body might execute once or several times, depending on how the model (`claude-opus-5-6` in Anthropic's tutorial examples) divides the task. The `stop_reason` check decides when to finish, so the count never has to be known up front.

**Should the `messages` array be rebuilt for each request?**
No. Create one list before the loop and append to it. Passing that same list each time means every request carries the complete prior context.

**What gets appended on each pass?**
Two messages, in this order. The first is Claude's whole previous response in the assistant role. The second is a user message holding the `tool_result` block, which is the container for the tool's output:

```python
messages.append({"role": "assistant", "content": response.content})
messages.append({
    "role": "user",
    "content": [{
        "type": "tool_result",
        "tool_use_id": tool_use.id,
        "content": json.dumps(result),
    }],
})
```

In this snippet `response` is the latest API response, `tool_use` is the `tool_use` block found in its content, and `result` is the dictionary your tool returned. If the response held several calls, the user message holds several `tool_result` blocks.